**Staircase walk as the fix for two flawed tuning habits**

The staircase walk treats Claude model tier and effort level as one surface and steps across it looking for the cheapest configuration that keeps quality acceptable. It replaces two habits. Picking a model at default effort and tuning effort afterward can never land on a stronger model at lower effort, which is frequently the cheapest cell. A full factorial sweep does land on it, but only after paying for every combination, most of which lie in the expensive corner. The walk can reach that cell while skipping the costly ones.